Nearly identical scores with a tool switched on and switched off are a warning about the eval. If a hillclimb, meaning iterative improvement of a Claude API application against eval results, is meant to tune that tool, the eval isn't measuring the thing being tuned. Memory stores and instruction files are subject to the same reasoning. An eval in this state has failed the check that the mechanism is wired, which requires the score to fall when the mechanism is disabled.